Weeks ago, Sam tidied up Claude Code by switching off integrations he wasn't using. Now he wants Claude to make a shared task spreadsheet for his game studio, and he's unsure whether that cleanup matters.

It does if he turned off Claude Docs. A shared spreadsheet comes from the Sheets artifact template, one of the templates on a claude.ai account that also work from Claude Code. Both the Docs and Sheets templates require the Claude Docs connector, because Claude uses it to write the content of both. Anyone who turned that connector off must turn it back on first. When it's connected, `/mcp` lists it as `claude.ai Claude Docs`.

Sam's session also needs artifacts available. On Team and Enterprise plans the template must be on for the organization, and on Enterprise plans with custom roles his role must include it.